**A teammate told me Claude on Google Cloud is basically bare chat, with no caching or structured outputs. True?**

Your teammate is mistaken. Claude Models on Google Cloud (Google managed) supports the Messages API along with these features, among others:

- Prompt caching
- Thinking
- Tool use
- Citations
- Structured outputs
- Resumable Messages, which is in beta
- Fast mode, limited to the models that support it

Some gaps do exist. The Files API, the Message Batches API, Agent Skills and Claude Managed Agents are among the things this offering doesn't support. For a feature not named here, find it in Anthropic's Features overview and open its page, which shows whether the Google-managed offering supports it.